Making an AI platform verifiably trustworthy takes a great deal of work, and so checking its quality belongs at the center of the effort, even though it can seem like something to handle afterward. That was part of the answer Anthropic received when it asked what nonprofits tend to underestimate as they deploy AI. The speaker was Laura Liibbe, senior director of product at the National Domestic Workers Alliance, whose organization runs Ask Aya, an AI support tool for domestic workers built on Claude.